**Bedrock has two endpoints for Claude, `bedrock-mantle` and `bedrock-runtime`. Separate Go imports, or one?**

One import covers both. In the Anthropic Go SDK, Amazon Bedrock support is in a single package:

```go
import "github.com/anthropics/anthropic-sdk-go/v2/bedrock"
```

What changes is the function you use, and the endpoint decides it. With `bedrock-mantle`, call `bedrock.NewMantleClient`, which streams over SSE. With `bedrock-runtime`, the endpoint for the `InvokeModel` API, use either `bedrock.WithLoadDefaultConfig(ctx)` or `bedrock.WithConfig(cfg)`, the second of which takes a config value from you.

Claude Platform on AWS is a different integration. It's in beta and has its own package, `github.com/anthropics/anthropic-sdk-go/v2/aws`.